`bash_20250124`, `text_editor_20250124` and `computer_20250124` are Claude API tool versions released on February 24, 2025. The bash and text editor versions have the same functionality as their predecessors, are independent of computer use, and require no beta header. The computer use version adds command options including `hold_key`, `left_mouse_down`, `left_mouse_up`, `scroll`, `triple_click` and `wait`. It requires this beta header:

```
computer-use-2025-01-24
```